Aiko contributes to a shared codebase with a dozen other people, and she is curious how her Claude Code report could tell her commits apart from theirs. The Receipts plugin works it out with local `git`. It first looks at the directories mentioned in her session history and runs `git rev-parse` in each to learn which ones are git repos. In those that are, it reads `user.email` and runs `git log`. The email is what lets it match commit authorship, so the count reflects her work. That matching happens locally, and according to the Receipts README her email is never sent. All of the plugin's `git` use is read-only.